`APIConnectionError.request` is an `httpx2.Request` in `anthropic` Python SDK 1.x, and `APIStatusError.response` is an `httpx2.Response`. `httpx2` is the API-compatible fork of `httpx`, so both objects carry the same attributes they had in 0.x and code that reads them runs unchanged. Edits are needed only where an annotation or an `isinstance` check names the old class.

```python
# 0.x
isinstance(err.response, httpx.Response)

# 1.x
isinstance(err.response, httpx2.Response)
```